A resumed `-p` run in Claude Code can stall: if the session has a deferred tool call and that tool is not available on resume, the call stays pending by default and your new prompt doesn't get through to Claude. To discard such a call instead, use Claude Code v2.1.319 or later and give `CLAUDE_CODE_DROP_UNAVAILABLE_DEFERRED_TOOL` the value `1`, for instance in `~/.claude/settings.json`:

```json
{
  "env": {
    "CLAUDE_CODE_DROP_UNAVAILABLE_DEFERRED_TOOL": "1"
  }
}
```